No .docx is to be written, and no cease-and-desist draft marked ready, until the user has explicitly engaged with a warning block headed "BEFORE THIS DRAFT GOES ANYWHERE". Claude is instructed to show that block word for word, ahead of both the in-chat draft and the file. An empty acknowledgment does not count, and is described as worse than having no gate at all. This checkpoint is the "loud gate," Step 7 of `/ip-legal:cease-desist --send`, the send mode of the `cease-desist` skill in Anthropic's claude-for-legal repository.